**A colleague says `runc` is just a third runtime option for self-hosted Claude Managed Agents, as safe as gVisor or Kata. True?**

Your colleague has the availability right and the safety wrong. When Kubernetes nodes can run neither gVisor nor Kata, self-hosted Claude Managed Agents can run sandboxes as ordinary containers under `runc`, the standard container runtime. What you give up is the separation from the kernel. With `runc`, the commands that agents execute use the same kernel as the node itself. If that kernel has a flaw, an agent can end up controlling the node along with every pod scheduled there. Anthropic recommends a sandboxed runtime, gVisor or Kata, so treat `runc` as the choice for nodes that can't run either.